A student writing his first C++ meeting bot wonders what his program should do when someone leaves a setting blank. The Zoom plugin's Linux transcription bot guide (in anthropics/knowledge-work-plugins) answers with an example `loadConfig()` function. It fills a `BotConfig` struct by calling `getenv()` for each variable, and the pattern `getenv("NAME") ?: "default"` supplies a fallback when the variable is missing. The meeting number is a `uint64_t`, so it is parsed with `std::stoull`; the two retry settings are integers parsed with `atoi`.

```cpp
cfg.meeting_number = std::stoull(getenv("ZOOM_MEETING_NUMBER") ?: "0");
cfg.bot_name = getenv("BOT_NAME") ?: "Transcription Bot";
cfg.join_retry_attempts = atoi(getenv("BOT_JOIN_RETRY_ATTEMPTS") ?: "5");
cfg.join_retry_interval_ms = atoi(getenv("BOT_JOIN_RETRY_INTERVAL_MS") ?: "60000");
```

With those variables unset, his bot is named "Transcription Bot", gets 5 join attempts and uses a 60000 ms retry interval.